**I just created a telemetry destination for our organization with the Anthropic Python SDK. Is there a built-in way to try it out? I assumed `retrieve` was the closest thing.**

There is a dedicated method for that. `client.organization.telemetry_destinations.test(destination_id)` tests the destination by sending POST /v1/organizations/telemetry_destinations/{destination_id}/test:

```python
result = client.organization.telemetry_destinations.test(destination_id)
```

The call on your SDK `client` takes the destination's ID and returns a `TelemetryDestinationTestResponse`. That differs from `retrieve(destination_id)`, which is a GET request to /v1/organizations/telemetry_destinations/{destination_id} and returns the `TelemetryDestination` object itself. Reach for `retrieve` to read the destination and for `test` to test it.